Organization webhooks (beta) give an organization on the Claude API a way to follow the status of its customer-managed encryption key (CMEK), the key held in its own key management service. One event can be sent after someone disables the key or removes Anthropic's access to it. A second event follows when the key works again. There are cases in which an encryption key event might not arrive.